Oleg, a freelance C++ programmer, has a bug report on a Linux video app modeled on a Zoom sample: the user's own camera picture looks fine, but the other participant's picture does not. He wants to know which file to open.

The `videosdk-linux-qt-quickstart` project, as laid out in the Zoom plugin's SDK wrappers guide (`anthropics/knowledge-work-plugins`), gives each job its own source file:

- `zoom_v-sdk_linux_bot_qt.cpp` is the main entry.
- `QtMainWindow.h/cpp` is the main window.
- `QtVideoWidget.h/cpp` displays video.
- `QtVideoRenderer.h/cpp` does YUV→RGB rendering, the conversion from the YUV color format to RGB.
- `QtPreviewVideoHandler.h/cpp` handles self video.
- `QtRemoteVideoHandler.h/cpp` handles remote video.

Because self video and remote video have separate handlers, `QtRemoteVideoHandler` is the class that matches Oleg's report, while `QtPreviewVideoHandler` covers the picture that already works. All of these files are listed under the project's `src/` folder.